Nadia deploys a support agent on serverless functions. Each follow-up message may run on a new instance, and she has been thinking about hand-copying conversation files between invocations.

The Claude Agent SDK has an option for this. Session files normally live only on the machine that created them. When Nadia attaches a session store adapter, through `sessionStore` in TypeScript or `session_store` in Python, the SDK mirrors transcripts to her own backend. A different host can then resume the session from there.

One condition needs care. The key used to look up a session in the store is derived from the working directory. The resuming run must therefore use a `cwd` that matches the one from the original run, so Nadia keeps the working directory identical across her function instances.